"Why is the lock file in `.gitignore`?" asked the reviewer on a veterinary clinic's appointment assistant. The author had treated Terraform's lock file as generated clutter, and the repository now held only the `main.tf` that describes the clinic's Claude agent.

For the Anthropic Terraform provider, which manages Claude Platform resources as code, that file belongs in version control. The provider is in beta, and during the beta both its resource types and the arguments they accept can change. A block that is written correctly today may therefore need editing later.

Committing the lock file is how a team chooses the moment to adopt those changes. The fix in this repository is to remove the entry from `.gitignore` and commit the lock file next to `main.tf`, so that the clinic's developers take on provider changes when they are ready for them.